Dozens of small scripts at a market research firm call Claude without saying which geography should handle inference. The developer who maintains them, Wen, is about to edit each script to add the value.

A Workspace-level default saves that effort. In the Claude API's Update Workspace endpoint (`POST /v1/organizations/workspaces/{workspace_id}`), `data_residency.default_inference_geo` is the inference geo applied when requests omit the parameter. Its value is `"global"` or `"us"`.

The default has to agree with `allowed_inference_geos`, the Workspace's permitted geos: it must be a member of that list, unless `allowed_inference_geos` is `"unrestricted"`. Pairing a default of `"global"` with a list holding only `"us"` breaks this rule. Wen permits both and picks `"us"` as the default:

```json
{
  "data_residency": {
    "allowed_inference_geos": ["global", "us"],
    "default_inference_geo": "us"
  }
}
```